Ruth owns her law firm's Claude Enterprise organization and has never touched the setting that merges chat with hands-on tasks. She wants to know whether staff will find a different app one morning without her doing anything.

They might. On November 16, 2026, Chat and Cowork unified turns on by default if no admin has turned it on or off for the organization. A choice already made, in either direction, stays. Owners and Primary Owners can turn it off at any time in Organization settings > Capabilities.

If Chat or Cloud code execution and file creation is off, nothing turns on that day, but after November 16 the experience turns on as soon as both are on. It isn't yet available with zero data retention, the HIPAA-ready configuration, or customer-managed encryption keys.